**POSIX requirement for self-hosted memory stores**

Memory stores in self-hosted Claude Managed Agents environments work on POSIX hosts only, meaning Linux or macOS. A case-sensitive filesystem is recommended on top of that, though it isn't a requirement. The host is where `EnvironmentWorker`, from the Python, TypeScript or Go SDK, downloads a working copy of each attached store under `/mnt/memory/`. Separately from the operating system condition, the feature isn't available on Claude Platform on AWS or on Claude Models on Google Cloud (Anthropic managed).